Beekeepers use a hive care assistant that both searches the web and opens pages to read them. Its developer wants searches to skip two spammy supply shops, and wants page reading held to university extension sites.

Web domain restrictions cover exactly these two Claude tools, `web_search` and `web_fetch`, and they are expressed through two fields. With `allowed_domains`, the tool can reach only the listed hosts. With `blocked_domains`, it can never reach the listed hosts. For the hive assistant, the two shops go in `blocked_domains` on `web_search`, and the extension sites go in `allowed_domains` on `web_fetch`.

In the Messages API (Available), the field sits on the tool in the request. In Managed Agents (Beta, header `managed-agents-2026-04-01`), it sits on that tool's entry in the agent toolset. Each entry there takes one of the two lists, so the two tools can be restricted differently.